A sourcing analyst screening cloud software companies needs quick tests for two questions: is growth balanced against profit, and does sales spending produce enough new recurring revenue? The benchmarking step of the unit-economics skill, in the private-equity plugin of Anthropic's anthropics/financial-services repository, offers one SaaS test for each.

The SaaS Rule of 40 adds the growth rate to the EBITDA margin (earnings before interest, taxes, depreciation and amortization as a share of revenue) and looks for a total above 40%. A company growing 30% with a 15% EBITDA margin totals 45% and clears it.

The SaaS Magic Number divides net new annual recurring revenue (ARR) by the prior period's sales and marketing spend, and looks for a result above 0.75x. The denominator is the prior period's spend, not the current period's.